**Before applying an MCP tunnel upgrade with Helm, how do I confirm which images it will deploy?**

Render the chart and inspect the output. For a Claude Enterprise MCP tunnel, go to the directory containing `values.yaml` and run `helm template` with the chart version and digest that you verified with cosign:

```bash
helm template mcp-tunnel \
  oci://us-docker.pkg.dev/anthropic-public-registry/charts/tunnel:<chart-version>@<chart-digest> \
  -n mcp-tunnel \
  -f values.yaml > rendered.yaml
```

Next, read every `image` entry in `rendered.yaml`. Go on only when each one carries a digest that you either verified or built yourself for this release. If your install isn't named `mcp-tunnel`, put its name in place of `mcp-tunnel` in the command.